**Q: My understanding is that individual recording in Zoom's Video SDK for Web needs participants to agree, and that an event tells my app about it. True?**

True. When individual recording is enabled in the Zoom Video SDK for Web, participants must consent, and the `individual-recording-change` event signals this. Its payload carries `state` and `userId`. The state 'Ask' means the host is asking the user to accept individual recording. 'Accept' reports that a user accepted, and 'Decline' reports that a user declined. The Zoom plugin's cloud recording guide, in Anthropic's knowledge-work-plugins repository, handles all three:

```javascript
client.on('individual-recording-change', (payload) => {
  const { state, userId } = payload;

  switch (state) {
    case 'Ask':
      showRecordingConsentDialog();
      break;
    case 'Accept':
      console.log('User', userId, 'accepted recording');
      break;
    case 'Decline':
      console.log('User', userId, 'declined recording');
      break;
  }
});
```